Shaun Smith and Kurtis Van Gent were the two people listed as WG Leads, the leaders of the working group, on the roster of the Model Context Protocol (MCP) Transports Working Group. The record of this pointed to `https://github.com/modelcontextprotocol/transports-wg/pull/71`. It followed the initial charter of 2026-08-23 and was the 2026-11-06 entry in the changelog of the group's charter.